A member of a Claude Team or Enterprise organization who needs more seats provisioned or a data export requested has to find the Primary Owner, because no other built-in role can take those actions. Anyone unsure which account holds that role can look it up in Claude by opening Settings and going to Account.